**Q: I'm writing `grading.json` for a skill-creator eval and used `name`, `met` and `details` for each result. Field names shouldn't matter as long as the meaning is clear, should they?**

They do matter. Anthropic's skill-creator skill, in the claude-plugins-official repository, requires the expectations array in `grading.json` to use the fields `text`, `passed` and `evidence`. It specifically rules out `name`/`met`/`details` and other variants, because the eval viewer depends on these exact field names. `grading.json` is the file saved in each run directory after a grader evaluates the assertions (the quantitative checks for a test case) against that run's outputs. Rename your three fields to `text`, `passed` and `evidence` before launching the viewer.